Copy Any Design, WeInc's plugin for Claude, leaves the decision to publish with the user. Its listing says, "Nothing goes public without your yes." Through the plugin, Claude can publish the rebuilt site to a free weinc.app address, and it can also connect a domain that the user owns.